**Q: We manage Claude Tag from code and use read-only mode, so the reply modes we push are locked, right?**

They aren't. Reply mode, the `reply_mode` setting that controls how Claude takes part in a Slack channel, can also be changed by people. When someone chooses a mode in Slack or in claude.ai, that choice replaces the stored value, and Claude Tag read-only mode doesn't prevent it.

Suppose your code stores `{"type": "automatic"}` on a channel and a person then picks **Only when @-mentioned**. The stored mode becomes `mention_only`. Tooling built on the Claude Tag API (beta, available only to Claude Enterprise organizations) should read the channel again when it needs the current mode, because the last value it wrote may have been replaced.